**Using plugins from an access-restricted repository**

A team that keeps its Claude Code plugin catalog in a repository requiring credentials needs no special command to use it. Git access must already work on your machine, since Claude Code relies on the credentials it finds there and will not ask you for others. That access also covers later operations: `/plugin install`, `/plugin marketplace update`, and `claude plugin update`. The host can be GitHub or another git server. Such a catalog is called a private marketplace, and the ordinary `claude plugin marketplace add` or in-session `/plugin marketplace add` registers it.

```text
/plugin marketplace add https://gitlab.example.com/your-group/your-marketplace.git#v1.0.0
```